**Managing a tunnel's certificates in the Claude API**

A tunnel's certificates are created and listed at one path, `/v1/tunnels/{tunnel_id}/certificates`: POST creates a certificate and GET lists them. One certificate is read with `GET /v1/tunnels/{tunnel_id}/certificates/{certificate_id}`, and it is archived like this:

```http
POST /v1/tunnels/{tunnel_id}/certificates/{certificate_id}/archive
anthropic-beta: mcp-tunnels-2026-06-22
```

That header is required on every one of these calls. They are Create, List, Get and Archive Tunnel Certificate in the Claude Tunnels API, which is in research preview and can change with no deprecation period.